# Short-answer practice: when does the Security posture check need a person?

The daily Security posture check compares endpoint results with attestation activities stored from the Compliance API Activity Feed. Placeholders stand in for what one source lacks, and row numbers come from the check's decision table.

**1. A control holds a row 15 placeholder (attestation most likely cleared), and today it fits row 15 again. Do you flag it?**
No. Placeholders for rows 9, 11, and 15 use the control alone as their key, and while one is unresolved nothing more is flagged for the control. It ends with a newer activity, a visible attestation, or two runs in a row that fit a different row.

**2. A control with stored `accepted_risk` was `passed` with `attestation` `null`, so it has a row 9 placeholder. The attestation now shows as `failed_check_accepted_risk`. What follows?**
The placeholder resolves and gets one review, because the risk is now in effect.

**3. A row 10 placeholder (attestation shown, activity missing) resolves after two runs without the attestation, both `descriptive`. Is review needed?**
It is not. Review is also skipped when a newer stored activity or an unresolved row 10 mismatch for the control explains the change. Any other case is flagged.

**4. Between those two runs, one run showed `not_evaluated`. Does the count start over?**
That run is ignored, as is a run that did not read the organization.

**5. An organization that used to return a 200 has returned a 404 on several runs in a row. Who hears about it?**
Ask someone with Security posture page access, once, whether the page was turned off. If it was not, contact your Anthropic representative: the organization might have been deleted, or your access, Security posture, or the endpoint might have ended for it.